One request to Claude can move a case to the Discovery stage, add a hearing to the calendar and create a task for a staff member to prepare exhibits. A simpler one can log 1.5 hours on a case for drafting a motion to compel. Both change records in MyCase, 8am's legal practice management software, and both appear as Advanced-plan example prompts in the Claude marketplace listing for the 8am MyCase plugin.